Four times a year, Marcus, a customer success manager, loses days to his quarterly business reviews (QBRs). He copies account details from one place, rereads the team playbook in another, and then writes the story of each customer's quarter from a blank page.

QBR prep, one of the agent ideas in the Agent SDK workshop (anthropics/agent-sdk-workshop), follows that same sequence. The agent pulls account data and a playbook, then drafts the QBR narrative.

The workshop pairs this idea with three tool categories: `support`, `knowledge` and `memory`. Its sub-agents are `researcher` and `writer`. All of these come from what the workshop already provides, since QBR prep is classed as working with the existing tool library. A colleague of Marcus who is doing the workshop can start on it with no new tool.